Given the marketplace address `git@git.example.com:tools/plugins.git`, Claude Code reads the host as `git.example.com`, the text between `@` and `:`, which is where git connects. A `git` URL starting with a scheme like `ssh://` or `https://` yields its hostname, as does a `url` source, while any `github` source counts as `github.com`. Marketplaces of type `file` or `directory` yield no host at all. These rules decide what a `hostPattern` regex in the managed `strictKnownMarketplaces` allowlist is compared with, and hostless sources never match such an entry.